# How to turn on `sshHostProgramsPreinstalled` in Claude Desktop

In an SSH remote session, Claude Desktop runs two programs on the host: a remote server and Claude Code. It normally places them in the SSH user's home directory. Where home directories can't run programs, such as on a `noexec` mount, an administrator can preinstall both on a Linux host under `/usr/libexec/claude-desktop-ssh` and turn on `sshHostProgramsPreinstalled`.

1. **Choose the delivery channel.** Use device management, and begin with a single pilot device. The key has no effect in the local configuration, in a bootstrap server's response, or in the Enterprise Admin Console.
2. **Check the app version.** The device must run a Claude Desktop version that supports the key. A version that doesn't recognize it can turn off other settings.
3. **Prepare the hosts.** Decide whether to hold the device's updates, then install the remote server and Claude Code that match the device's version.
4. **Pick a quiet time.** Switching the key interrupts running work, and Claude Desktop can apply it without being restarted. Tell users beforehand, and deliver the change when nothing runs on the hosts, counting overnight runs.
5. **Set the key.** Give it the value `true` in the machine-level profile or policy, alongside your other Claude Desktop keys. If the profile or policy holds this key alone, the local configuration stays in force, but other behaviors on the device change.
6. **Confirm the result.** Have the user quit Claude Desktop, reopen it, and connect to a host. Then look in the device's logs directory for this text in `ssh.log`:

```text
two programs preinstalled on SSH hosts
```

Repeat the last step on every device as the rollout widens. When Claude Desktop can't read a device's policy, it can upload both programs to home directories, just as it does without the key.